If the right outcome of a review is to use the team's own Data Processing Agreement template, Claude retrieves that template from the seed docs path listed in the config CLAUDE.md. Writing a fresh agreement from nothing is outside the job. That limit is one of the stated exclusions of `dpa-review`, the skill for reviewing such agreements in the privacy-legal plugin of Anthropic's claude-for-legal repository.